**No reasoning printed before the call: is something wrong?**

Sometimes a tool-using agent on the Claude API prints a tool call with no reasoning ahead of it. In an illustrative inventory run on `claude-opus-5-6`, a follow-up turn opens with just `[tool_use] MUG-9`, and thinking appears only after the result comes back. Nothing has failed: Claude can skip thinking when the next step is obvious. A loop that examines each content block's type, without assuming that thinking comes first, needs no extra branch for it. The setting behind this behavior is adaptive thinking, `"type": "adaptive"`.